A portfolio update letter, a market research summary, a due diligence report with structured findings, an investment memo and a committee presentation can all be requested as Word documents. An asset manager preparing an update letter, for example, can ask Claude to produce it in that format. These outputs make up the Word document capabilities of Claude for Financial Services.